Riders who ask a ferry-timetable bot "is the 9:15 running?" get a reply that includes a block of reasoning, just as riders with three-island connection puzzles do. The developer had assumed that Claude Opus 4.5 would skip the reasoning on easy questions and suspects a bug.

The bot sends `thinking.type: "enabled"` with `budget_tokens`, which is extended thinking, a legacy feature for earlier models. With it on, Claude Opus 4.5 thinks at the start of each assistant turn, whether or not the request is hard. A yes-or-no question gets thinking too.

Nothing else about the thinking is special to this mode. Thinking blocks, summaries, signatures and billing work as they do for all thinking on Claude Platform, so the bot's response handling needs no separate path. Extended thinking is deprecated; adaptive thinking is the recommended alternative on any model that accepts it.